While wiring Claude usage records into an alerting tool for a manufacturing firm, a developer keeps getting a 404 whose message is nothing more than `Not found`. She needs a short order of checks.

On Anthropic's Compliance API, that bare message usually means the request did not authenticate or the path does not exist. The credential comes first. The key must travel in the `x-api-key` header, and it must start with `sk-ant-api01-` (a Compliance Access Key) or `sk-ant-admin01-` (a Console Admin API key):

```text
GET /v1/compliance/activities
x-api-key: sk-ant-api01-...
```

If the header and key are right and only one path fails while others succeed, the path is the suspect, and she should check it against the Compliance API reference. The Security posture and transparency log endpoints have their own causes for a bare `Not found`.